**Q: We bill our internal teams for Claude Code usage with a markup on top. I was under the impression the pricing `multiplier` can't go over 1. Still true?**

That belief is out of date. Claude Code 2.1.271 (September 14, 2026) added support for a `multiplier` above 1, with 10 as the upper limit. The stated purpose was your case: marked-up internal chargeback rates, meaning rates an organization charges its own teams above the base price.

Two configurations gained the wider range. One was the `modelPricing` managed setting, and the other was the `pricing` block of the Claude apps gateway. In either place, values above 10 were outside what that release supported.